**Q: Does adding someone as a Claude Tag channel manager change their access level?**

It depends on their current level. Channel managers, an Enterprise plan role for setting up Claude in specific Slack channels, rely on a custom role that works only on the **Custom roles** access level. A member on the User or Claude Code user level moves to **Custom roles** in the same step as being added; if they already hold other custom roles, you confirm the move first. A member on any other level shows **Not in effect** until you change their level on the Members page.

The move doesn't happen if your identity provider manages access levels, or if you're a Claude Tag admin whose role lacks **User Management** set to **Can manage**.